**Where Anthropic fetches signing keys for a discovery-mode issuer**

For a federation issuer (a trusted external OIDC identity provider in the Claude API) that uses discovery mode and lacks a `discovery_base`, one URL does two jobs. Anthropic retrieves the OIDC discovery document and the signing keys from it, and it is also the value compared with the `iss` claim of a JWT. Editing that URL to match a new `iss` value therefore moves the JWKS source too. The field is `issuer_url`, which the beta Update Federation Issuer endpoint accepts as an optional string of at least one character.